**"Being clear and direct" in Claude prompting: what is it?**

It is a prompting technique, taught in the Claude Academy course "Claude with Amazon Bedrock", that applies two principles to the first line of a prompt: clarity and directness. The aim is simple language that leaves no room for ambiguity about what you want Claude to do.

Clarity covers the wording, so the task is stated plainly and up front. Directness covers the structure, so the request is an instruction that begins with an action verb instead of a question. A line like "Identify three countries that use geothermal energy." satisfies both principles.